The credential lookup order applies when code gives a Python v2 or TypeScript v1 Anthropic client no credential for the Claude API. The client takes the first match and uses nothing further down:

1. `ANTHROPIC_API_KEY`
2. `ANTHROPIC_AUTH_TOKEN`
3. the profile that `ANTHROPIC_PROFILE` names
4. the workload identity federation variables
5. the active profile on disk

If the first two variables are both set, the API key is chosen and the client logs a warning once.